An app that needs a persistent stream of Zoom events but exposes no public endpoint can use Zoom's WebSockets, while real-time notification across 100+ event types comes from webhooks. Flexible querying through the one endpoint `v3/graphql` is the job of the beta GraphQL API. For file and archive transcription, done via Build-platform JWT-authenticated endpoints, the Zoom plugin's `build-zoom-rest-api-app` skill in anthropics/knowledge-work-plugins names AI Services / Scribe.